# Decision guide: memory and secrets on a self-hosted environment

A Claude Managed Agents session runs in an environment, either Anthropic's cloud sandbox or a self-hosted one. Before choosing self-hosting, check these points, drawn from the launch-your-agent repository's feature inventory as refreshed on 2026-09-21.

**Does the agent need cross-session memory?** Self-hosted sessions can attach memory stores, and memory stores are the only resource type they accept. In general, each store is mounted as its own directory under `/mnt/memory/`, named by a slug of the store name, with the exact location given as `mount_path` on the session's resource. The agent needs the agent toolset, because it reads and writes the store with normal file tools. A mount note is added to the system prompt, and writes sync across sessions sharing the store.

**Which worker will run?** Use the Python, TypeScript or Go SDK worker if stores are needed. It downloads each store to its `mount_path` and syncs changes back on an interval. The `ant beta:worker` CLI worker does not mount stores.

**Is the deployment on Claude Platform on AWS?** Memory stores on self-hosted environments are not available there.

**Does the agent rely on `environment_variable` vault credentials?** These were not yet supported on self-hosted environments. Where they work, such a credential is keyed by `secret_name`, held as an opaque placeholder and substituted only at egress, keeping the value hidden from the agent. An optional `injection_location` `{header, body}` sets where substitution occurs (both by API default, header only for Console-created credentials). Its `networking.allowed_hosts` is separate from environment-level networking, and both must permit the host. These credentials break SigV4 and other signature-based clients.